Amazon Location Service is a plugin listed in the Claude plugin marketplace on claude.com, and it shares its name with the service that it helps developers use. It guides developers through adding maps, places search, geocoding, routing and other geospatial features to their applications with Amazon Location Service. Its guidance also takes in authentication setup, SDK integration and best practices.